Luis, an event planner, tweaked the wording in a package he installed in Cowork so that it matches how he briefs vendors. Now he avoids anything that looks like a newer version, afraid that his changes will be silently wiped out.

Cowork guards against that surprise. It checks for updates to each plugin (a package that extends what Claude can do) from the marketplace the plugin came from. If you've edited a plugin's files locally, Cowork detects the change and warns you before an update would overwrite it. Luis can therefore treat the warning as his signal: it appears ahead of the overwrite, telling him that the update would replace files he changed. An update can still overwrite local edits, so he should read the warning before going ahead.